A used-car buying guide places one cache marker on its system prompt, yet some Claude API responses report extra cache writes. They appear on turns where the guide checks current prices online, and the developer suspects a bug.

The field to read is `usage.cache_creation`, which splits `cache_creation_input_tokens` by TTL, the cache entry's lifetime:

- `ephemeral_5m_input_tokens` counts 5-minute writes.
- `ephemeral_1h_input_tokens` counts 1-hour writes.

Server tools such as web search automatically insert a 5-minute cache write after their tool results when the request already uses caching. The write lands at a position the developer never marked. It is expected behavior and not an invalidator. If the guide's extra tokens fall under `ephemeral_5m_input_tokens` on web-search turns, this automatic write accounts for them and the prompt needs no repair.